An automation job at a drone-mapping service is supposed to add a new encryption key registration, adjust an existing one and remove an outdated one. All three steps stop with HTTP 403, and the job's identity holds `roles/claude.user`.

On Claude Models on Google Cloud (Anthropic managed), each step has its own route and Google Cloud IAM permission:

| Step | Route | Permission |
| --- | --- | --- |
| Add | `POST /v1/organizations/external_keys` | `externalKeys.create` |
| Change | `POST /v1/organizations/external_keys/{external_key_id}` | `externalKeys.update` |
| Remove | `DELETE /v1/organizations/external_keys/{external_key_id}` | `externalKeys.delete` |

A change is a `POST` to the registration's ID, and a removal is a `DELETE` on the same path. The predefined User and Viewer roles can't call any of the three routes. The developer reruns the job under an identity with `roles/claude.admin`, the only predefined role that includes these permissions.